A coffee roaster's agent plans purchases for forty blends and gets bean prices from a function on the roaster's server. The worker collects price requests and answers them only when the session goes quiet, so some requests sit unanswered.

The session runs on Claude Managed Agents (beta) with a workflow run: many agents, each in its own thread, driven by a program that the agent wrote. The price function is a custom tool, which the client runs. The session turns `idle` with `requires_action` when a thread waits on the client and no thread is working. If other threads are still busy, one thread can wait on the client while the status remains `running`.

The fix is to drop the queue and respond to each `agent.custom_tool_use` event as it arrives on the stream. When a `requires_action` idle does come, the worker keeps reading.